"Building a Session Browser" is recipe 05 of the Claude Agent SDK cookbook in anthropics/claude-cookbooks (notebook `05_Building_a_session_browser.ipynb`, companion code `session_browser_demo/`). It builds a conversation-history sidebar by reading the SDK's on-disk session transcripts instead of writing a parser. The recipe shows paginated session lists with branch, title and last-modified metadata, and it replays a stored session's messages without spawning the agent. It also renames, tags and filters sessions, and forks a session at any point so the fork can be resumed as a live `query()` call.